**`serviceAccountToken` audience must mirror the federation rule**

`serviceAccountToken`, the Kubernetes projection that writes a JWT into a pod, takes an `audience` that has to equal the one required by the Workload Identity Federation (WIF) rule. In the pod spec:

```yaml
- serviceAccountToken:
    audience: https://api.anthropic.com
    expirationSeconds: 600
    path: token
```

In the rule's `match` block:

```json
"audience": "https://api.anthropic.com"
```

A Kubernetes rule for the Claude API should always require this matcher. With both sides set, Anthropic rejects the cluster's default-audience tokens.